**Q: I went over my Claude limits this week and got billed for extra usage. Now I have a free limit reset. If I use it, do I get that money back?**

No. A Claude limit reset doesn't refund extra usage that you've already been billed for, and your usage credit balance stays the same after you use it. What the reset restores is usage under your limits, according to its type: a five-hour reset refills the five-hour session limit, a weekly reset refills the weekly usage limit, and a Fable limit reset returns weekly usage spent on Fable models and refills the five-hour limit on accounts that have one. Anthropic gives these resets occasionally to eligible plans.